**Q: New to this. If I build an always-on agent, it isn't literally burning tokens around the clock, right?**

Right. Anthropic's guide "Building always-on agents" states that such an agent is not actually "always on" and that the phrase only describes the user experience. The agent operates as a repeating cycle of brief runs separated by long stretches asleep, and no tokens are spent while it sleeps. A run is one period of work: an event arrives, a session starts, the agent loop runs, and the run writes back to stored state that carries over to later runs. Then the agent goes back to sleep, and the cycle repeats indefinitely.